Kenji already turned on prompt caching in his Claude API app for novel manuscripts, so he is puzzled that an editor's opening question about a newly loaded book still takes a long time to start answering.

The cause is the order of work. With standard prompt caching, the first request that carries a large context has two jobs after the user submits: it loads the context into the cache and it generates the response. That makes time to first token, the wait before any text appears, long. Speculative prompt caching, a Claude Cookbook pattern, moves cache creation into the period when the editor is typing. Kenji sends the manuscript, marked with `"cache_control": {"type": "ephemeral"}`, in a `max_tokens=1` request as typing begins. The submitted question, sent with exactly the same context, then uses the warm cache.